A legal assistant is naming folders for the firm's engagements and has two questions. What should the names look like, and is an old closed file at risk if its name matches that of a current one?

The `matter-workspace` skill in Anthropic's `litigation-legal` plugin calls these names slugs. A slug identifies a matter and serves as its folder name under `matters/`. Slugs are lowercase with hyphens, and the skill's own examples are `acme-msa-2026`, `zenith-renewal` and `vendor-xyz-nda`.

On the second question, closed matters are moved into a separate `_archived/` folder. If a slug is reused across archived and active matters, the archived one is preserved under `_archived/<slug>/`. The `new <slug>` subcommand also has Claude check both locations first and ask for a different slug when the name is already taken.